When the tools in a Claude Managed Agents (beta) agent toolset should default to the `auto` permission policy, under which a call can pause for approval, the setting goes in the toolset's default configuration. With the Anthropic Rust SDK, chain this onto `BetaManagedAgentsAgentToolset20260401Params::new()`:

```rust
.default_config(
    BetaManagedAgentsAgentToolsetDefaultConfigParams::new()
        .permission_policy(BetaManagedAgentsPermissionPolicy::auto()),
)
```

The policy value itself comes from the constructor `BetaManagedAgentsPermissionPolicy::auto()`.